**Q: Versions are updated and skills and memory settings are done. What else should I handle before changing the configuration from our cloud provider to Claude Enterprise in Claude Desktop?**

Three more preparations:

1. **Security controls.** Cloud provider controls that stop applying in Claude Enterprise need replacements.
2. **The folder list.** If you set `allowedWorkspaceFolders`, check it. Unlike most cloud provider keys, a list in the policy or profile also applies in Claude Enterprise and limits which folders the migration brings. Changing it later doesn't restore folders that were left out, so users would have to attach them again.
3. **Designs and slide decks.** If you are moving everyone to Claude Enterprise, have users export the designs and decks they need to files before the configuration change.